**Checking a different channel's standing work from where you are**

During a planning chat in the operations channel, Yuki needs to know which recurring jobs Claude runs in the warehouse team's channel. She would rather not leave the conversation or fill it with another team's list.

Claude Tag, which is Claude working in Slack, calls these jobs routines: scheduled jobs, watched channels, and other standing work. The `!scheduled` command lists them, and it accepts a channel mention or a channel ID:

```text
@Claude !scheduled #other-channel
```

Yuki puts the warehouse channel's mention in place of `#other-channel`. Two conditions apply: she must be a member of that channel, and it must belong to her organization. Claude sends the list in a reply only she can see, so the warehouse channel's routines aren't posted for everyone in operations. In a Slack Connect channel, one shared with another company, `!scheduled` doesn't work.